**Q: Okta client_credentials with a private key, for Claude API federation. Form fields? And which response field goes to the SDK?**

A: Send four form fields in a POST to `/v1/token` under your Okta custom authorization server's issuer URL. In Python:

```python
response = httpx2.post(
    f"{os.environ['OKTA_ISSUER']}/v1/token",
    data={
        "grant_type": "client_credentials",
        "scope": "anthropic.access",
        "client_assertion_type": "urn:ietf:params:oauth:client-assertion-type:jwt-bearer",
        "client_assertion": build_signed_client_assertion(),
    },
)
response.raise_for_status()
okta_jwt = response.json()["access_token"]
```

`build_signed_client_assertion()` stands for your own code, which builds an RFC 7523 JWT signed with the Okta app's private key. `anthropic.access` is an example scope name, so use one your service app has been granted, because Okta rejects `client_credentials` requests that lack a granted scope. The `access_token` field in Okta's JSON response is the JWT you give the Anthropic SDK as the identity token for Workload Identity Federation.